**What could go wrong if setup stays enabled with my own CA?**

*I prefer fewer toggles. Our Claude Enterprise MCP tunnel stack is on Argo CD with our own CA, and I'd like to leave `setup.skip` at `false` permanently. I assume a bad CA or domain would simply be rejected.*

The setup component can't reject it, because it has no way to check your CA or your domain against the tunnel. With `setup.skip` at `false`, it runs on each full sync. Suppose someone changes the CA's Secret or edits `tunnel.domain`, and a full sync follows: that run can give your running pods a certificate that the tunnel doesn't trust.

For that reason, set `setup.skip: true` after the first sync, sync again, and keep it `true` except for a deliberate single setup run.